Picture a PDF report that has to be summarized in a single request and, in a separate workflow, examined by an agent in a sandbox. A developer using Claude Models on Google Cloud (Anthropic managed) has a route for each job: a `document` block in the Messages API for the first, and Managed Agents for the second. Both have Available status across all models. The stored report and its `file_id` come from the Files API.